Olu is writing a command-line tool that connects to Model Context Protocol (MCP) servers. After sign-in, an authorization code comes back in the authorization response, and Olu asks what would stop someone who captured that code from trading it for an access token first.

PKCE is the mitigation MCP requires. With PKCE, the client creates a secret verifier-challenge pair, which ensures that only the original requestor can exchange an authorization code for tokens. This helps prevent authorization code interception and injection attacks.

The MCP authorization specification, version 2026-07-28, sets two obligations for clients. They MUST implement PKCE according to OAuth 2.1 Section 7.5.2, and they MUST verify that the authorization server supports PKCE before going ahead with authorization. Olu's tool first confirms support through the authorization server's metadata, then creates the verifier-challenge pair and starts the flow.